**The project-to-profile link in EFS: an AWS call, then an Anthropic call**

The project-to-profile link connects an end customer's Amazon Bedrock project to their Enterprise Frontier Safeguards (EFS) user profile, and a platform makes it in two calls. First, the AWS CLI returns a new `applicationToken`, good for about an hour:

```bash
aws bedrock start-trusted-access-program-project-application \
  --program-identifier anthropic-efs \
  --project-identifier "$PROJECT_ID" \
  --region us-east-1
```

Second, the platform posts that token as `application_token` to Anthropic's `/v1/user_profiles/{profile_id}/providers/aws/bedrock_workspaces` endpoint, with the beta header value `user-profiles-bedrock-workspaces-2026-10-21`.